**Q: A colleague told me the Pyvar Portfolio Analytics plugin goes beyond optimisers and Sharpe ratios, and that it does attribution and factor models too. Did I understand her correctly?**

Yes, you did. Among its 50 functions, the Pyvar Portfolio Analytics plugin in the Claude marketplace covers Brinson attribution and Fama-French factor models, which its short description lists as FF5. The same description names three further areas by their abbreviations: PCA, HMM and ESG. They sit alongside the Markowitz, Black-Litterman and risk-parity optimisation functions and the Sharpe, Sortino and drawdown measures that you already had in mind.